**Changing an agent's configuration for one session only**

A developer using Claude Managed Agents (beta) may want a different model, system prompt, tool list, skill list or MCP server list for a single session without editing the saved agent. The replacement values travel in the session request, next to the agent's `id`, and the stored agent keeps its own configuration. Leaving out `version` selects the latest version. On `POST /v1/sessions`, this object is the `agent` value whose type is `agent_with_overrides`.

```json
{
  "environment_id": "ENVIRONMENT_ID",
  "agent": {
    "type": "agent_with_overrides",
    "id": "AGENT_ID",
    "model": "claude-opus-5-5"
  }
}
```